A workspace ID on Claude Platform starts with `wrkspc_`, as in `wrkspc_01JwQvzr7rXLA5AGx3HKfFUJ`. The default workspace, which every organization has, is identified in the same format as any other workspace. Its ID shows up in the `anthropic-workspace-id` response header on API responses. It also appears in the `scope` field of a Developer API key that is scoped to the default workspace.